Having access to Enterprise Frontier Safeguards (EFS) and being cleared to offer it to customers on Claude Platform can be separate questions. An organization that holds or formerly held EFS solely for its own use needs its Anthropic account team, or the sales team if it has none, to confirm that it can offer EFS. Access itself is visible in the Claude Console at platform.claude.com/settings/programs, and a reload after a few minutes is the first remedy if nothing shows. The sign to look for is the **Configure** button on **Enterprise Frontier Safeguards**.